Someone working in a project or a Code folder may see new work open on the old model even after the organization's default has changed. Claude Desktop on third-party (3P) 20.12914.0 or later uses the model last picked on that project's page or in that folder, and it keeps the model a user saved for new projects in **Settings**. The same holds for users on custom-named models, including an application inference profile or a gateway alias like `claude-smart`. All of these are exceptions to the one-time replacement that follows when an administrator puts a new model first in `inferenceModels`.